The `content_block_stop` event closes each individual tool call in a streamed Claude API response, which gives an agent loop an earlier moment to start an independent tool than the end of the whole response. Starting there breaks the usual rule of checking the stop reason before running a tool, so it is allowed for read-only tools only. Before launching, validate the parsed input against the tool's schema. Afterwards, throw the result away if the response ends with any stop reason other than `tool_use`.